Amara, who leads marketing at a publishing house, is mapping out what she can hand to Claude. She asks whether she could add a new linked app or set up a new group of colleagues in her automation account from the chat, or only look at the ones that exist.

The tool list of the Make plugin for Claude shows just two tools for connections and two for teams:

```
connections_list
connections_get
teams_list
teams_get
```

Each pair consists of a list tool and a get tool. Unlike scenarios and data stores, which appear in the Make plugin's listing with create, update and delete tools, connections and teams have no such entries. From the listed tools, Amara can see her Make connections and teams and fetch one, but the list names nothing for creating, updating or deleting them.